**When Claude Tag usage reads $0.00**

An admin may see $0.00 on the Usage page even though Claude Tag (Claude in the team's Slack channels) has been doing work. Promotional-credit usage is displayed that way. A related point matters for organizations with a negotiated discount: the discount is applied on the invoice, while the spend limits, which reset monthly, are measured at list price. The figure to consult for promotional-credit usage is on the Analytics page, in the List price column.